**"Malformed key" error with zero network traffic**

*A command-line tool in my Claude Managed Agents sandbox quits immediately and complains about the key's format. The vendor never saw a request. I've pasted the key into the vault three times.*

Pasting it again won't help, because the tool never reads the value you stored. For an `environment_variable` vault credential, the sandbox variable holds an opaque placeholder. The real key replaces it only at egress, once a request has left the sandbox. A client that inspects the credential's format locally, for instance by checking for an `sk-` prefix, is testing the placeholder and may fail at startup. A rejection that arrives before any network call points to this local validation.